**Which startup errors relate to an ended sign-in or the gateway?**

*We ship an internal app on the TypeScript Agent SDK, and I'm writing user-facing messages for `gateway_signin_required`, `gateway_access_denied` and `org_signin_ended`. What happened in each case?*

Each is a value of `startup_failure_reason`, the result field (Agent SDK v0.3.274 or later) that says why Claude Code refused to start.

- `gateway_signin_required`: The Cloud gateway ended this sign-in.
- `gateway_access_denied`: The managed settings request to the Cloud gateway came back with a 403. The gateway's troubleshooting table covers this case.
- `org_signin_ended`: The user's Enterprise Admin Console sign-in has ended. This value requires Agent SDK v0.3.336 or later.

For `org_signin_ended`, don't retry automatically, because a retry fails until the user signs in again. Prompt them to sign in.